Tests for a login feature are already written, and a junior developer at a game studio wonders whether to have Claude Code satisfy all of them in one go. Anthropic's agentic coding guide advises otherwise: implement features incrementally, breaking the request into small, testable chunks. Claude Code should write just enough code to make one test pass at a time. The guide's example order fits this feature: begin with basic login validation, then add password hashing, then session management. This advice is part of the guide's test-driven development approach, where tests are written before the code. The guide offers that approach as the fix for handing agentic tools massive, unbounded tasks, which it says often gives new users poor results.